**Checking whether usage reports were opened**

Viewing a usage report is an audited action in Claude's compliance activity feed, which is available at `GET /v1/compliance/activities`. The two reports have separate event names, so they can be filtered apart with `activity_types[]`. A look at the messages usage report is logged as `platform_usage_report_messages_viewed`, while a look at the Claude Code usage report is logged as `platform_usage_report_claude_code_viewed`.